So that nobody on a Google Meet call has to write the notes and action items, Claude can join the call and write them. It appears as a visible participant, so the people in the meeting can see that it is there. Anthropic offers this through Claude Meetings, a beta feature rolling out on Claude Team and Enterprise plans as of November 12, 2026.